`finally` is where Anthropic's manual TypeScript loop for the beta browser toolset closes its driver, the object that operates the browser for Claude. The whole request loop sits in `try`, so `close` runs on exit. `MyBrowser` is the example driver class.

```typescript
const browser = new MyBrowser(backend, { urlPolicy });
try {
  // request loop
} finally {
  await browser.close();
}
```

The Python SDK example uses the driver as a context manager in a `with` statement. A call made after `close` raises `ToolsetUsageError`.